Own branding is a standing expectation in the Claude Managed Agents (beta) branding guidelines. A partner that integrates the feature should keep its product under its own brand identity. The product should not appear to be Claude Code, should not appear to be Claude Cowork, and should not appear to be any other Anthropic product. Because the last category covers every Anthropic product, the rule reaches further than the two products it names. It applies to the product as a whole, in addition to the lists of allowed and disallowed names for Claude.